**`issuer_id` filter on List Federation Rules**

`issuer_id` is an optional string query parameter on `GET /v1/organizations/federation_rules`, the beta List Federation Rules endpoint of the Claude API. When supplied, it limits the results to federation rules that reference that federation issuer.

```bash
curl "https://api.anthropic.com/v1/organizations/federation_rules?issuer_id=$ISSUER_ID" \
    -H 'anthropic-version: 2026-10-21' \
    -H "Authorization: Bearer $ANTHROPIC_API_KEY"
```

Here `$ISSUER_ID` stands for the issuer's ID. The bearer value has to be an `org:admin` OAuth access token, because Admin API keys are not accepted.